How did each mix of model, effort and thinking perform, and which levers were attempted on the Claude API workload? A measured latency-optimization search answers both in writing. Each such mix is called a configuration, and all of them appear under the results as a plot or a table. The account of what was tried is the options table, with one row per lever looked at. Both belong to the search's report.